**Q: I assumed memory paths on Amazon Bedrock work like my laptop's file paths, so `notes.md` or `/projects/../notes.md` should be fine, and capitalization shouldn't matter. Right?**

No, the rules are stricter. With the Claude API's beta Create a Memory endpoint on Amazon Bedrock, the `path` body parameter sets where the memory sits in the memory store, for example `/projects/foo/notes.md`.

- It must start with `/`, so `notes.md` is invalid.
- It has 1 to 20 segments, the pieces separated by slashes. The path `/projects/foo/notes.md` has three.
- No segment can be `.` or `..`, which rules out `/projects/../notes.md`.
- No segment can be empty, so `/projects//notes.md` breaks the rules as well.

Paths are also case-sensitive: `/projects/Notes.md` and `/projects/notes.md` are two different paths.